**Briefing: "Picking the right model" at Code with Claude London**

"Picking the right model" is a session from Code with Claude in London. Its subject is model selection, meaning the decision about which model to use for a particular job. The session page on claude.com describes the content in one sentence: "Hands-on techniques for testing and comparing models against your use case, so you can make a confident call each time a new release ships."

That description contains three ideas.

- **The material is practical.** The techniques are described as hands-on, and they cover two activities: testing models and comparing them.
- **The yardstick is your own work.** Models are measured against your use case, which is the task that you need a model to perform.
- **The decision recurs.** The stated goal is a confident call on every new release, so the techniques are meant to be used again whenever another model ships.

A recording is offered to anyone who wants to see the London session. The session page carries a "Watch recording" option and is found at https://claude.com/code-with-claude/session/ldn-picking-the-right-model.